**Q: I have a desktop app built on Electron and want Zoom calls to happen inside it. Does the Zoom plugin for Claude have anything for that?**

Yes. The Zoom plugin, a partner-built Claude plugin kept in the anthropics/knowledge-work-plugins GitHub repository, covers this with a use case called "Electron Meeting Embed." It sits under the plugin's general skill, at `partner-built/zoom-plugin/skills/general/use-cases/electron-meeting-embed.md`. The flow is meant for cases where Zoom meetings need to be embedded inside a desktop Electron application. It lists when to choose this path, which of the plugin's skills to chain together, and a typical five-step flow running from backend token signing to SDK cleanup.